# Decision guide: where a fact belongs in the earnings preview appendix

In the report template of the earnings-preview-beta skill (S&P Global plugin, anthropics/financial-services repository), each claim links to a row in "Appendix: Data Sources & Calculations". The six available groups are Quarterly Financials, Valuation, Transcript Claims, Estimates & Consensus, News & Analyst Commentary, and Stock Performance. Four common cases follow.

**If the fact is the current share price or market cap,** file it under Valuation and cite the S&P Capital IQ call that returned it:

```
get_prices_from_identifiers(identifier='[TICKER]', periodicity='day')
get_capitalization_from_identifiers(identifier='[TICKER]', capitalization='market_cap')
```

**If it is NTM P/E** (next-twelve-months price-to-earnings), it also goes under Valuation, even though it rests on estimates. Show price divided by NTM earnings per share (EPS), which is the total of the next 4 quarterly consensus mean EPS estimates, and cite:

```
get_consensus_estimates_from_identifiers(identifier='[TICKER]', period_type='quarterly', num_periods_forward=4)
```

**If it is the consensus EPS figure for the upcoming quarter,** use Estimates & Consensus. The template's row supplies an excerpt, a link to the URL that Kensho search returned, and the query that found it:

```
search("[TICKER] earnings estimates consensus EPS revenue upcoming quarter")
```

**If it is an analyst upgrade or similar news,** use News & Analyst Commentary with the same three parts: excerpt, link and query. The example query there is:

```
search("[TICKER] analyst ratings price target upgrades downgrades")
```

Consensus data therefore appears in two forms in the template: through a Capital IQ call in the NTM P/E row, and through a Kensho search citation in the consensus row.